Returning more per call is a tool-design lever for agent latency on the Claude API. A tool can serve bigger pages of results, or accept several IDs in a single call. Either change lets a heavy task finish in fewer model calls, and each call avoided removes one wait for a first token. The gain has to be balanced against the additional input tokens and the growth of the context.